Claude Desktop on Linux does not download or install its own updates. With the standard installer apt installs them, and with the offline installer the agency delivers each new version. Neither the Claude for Government **Block automatic updates** setting nor the `disableAutoUpdates` key changes those updates. Used together, with the key in `/etc/claude-desktop/managed-settings.json`, they stop the app's own check of Anthropic's update hosts for a new version:

```json
{
  "bootstrapUrl": "https://<claude-for-government-host>/gateway-api/user/bootstrap",
  "disableDeploymentModeChooser": true,
  "disableAutoUpdates": true
}
```

On Claude Desktop 4.16336.0 or later, the file also needs `"deploymentMode": "3p"`.